**Decision guide: which Operations skill fits the task?**

The Operations plugin for Claude, found in the Claude marketplace at claude.com/marketplace/plugins/operations-anthropics, covers two operational workflows: parsing KYC (know your customer) documents and evaluating a record against a rules grid. It includes two skills, `kyc-doc-parse` and `kyc-rules`. Choosing between them depends on what state the onboarding material is in and what answer is needed.

**Is the onboarding packet still unparsed?** Start with `kyc-doc-parse`. The plugin's listing describes it as the first step of KYC screening, and it accepts a packet for either an investor or a client.

**Is the goal to get the packet's contents into structured form?** That is also the job of `kyc-doc-parse`. The fields it produces cover identity, ownership, control, source of funds, and a document inventory.

**Does a parsed onboarding record already exist?** Move on to `kyc-rules`, which is meant to be used after `kyc-doc-parse`. It applies the firm's KYC/AML rules grid to the parsed record, where AML means anti-money laundering.

**Is a risk rating needed?** The rating is assigned by `kyc-rules`.

**Does a reviewer want to see how the record fared against each rule?** The `kyc-rules` skill lists every rule outcome and cites the rule behind each one.

**Is the question what is absent, or what should be escalated?** Flagging missing items and escalation-worthy points is the third function that the listing gives for `kyc-rules`.

When a task runs from a new packet through to a rating, both skills apply, and the order is the one the listing sets out: `kyc-doc-parse` first, then `kyc-rules`.